**Q: Which tools does the Strand AI connector expose to Claude? I want the exact names.**

The Strand AI connector for Claude, used to predict spatial proteomics from H&E histology slides, provides ten tools:

```
cancel_job
download_results
get_job
get_sample
list_markers
list_samples
segment_sample
submit_job
update_sample
upload_sample
```

Going by their names, five deal with samples (`upload_sample`, `list_samples`, `get_sample`, `update_sample`, `segment_sample`), three deal with jobs (`submit_job`, `get_job`, `cancel_job`), and the remaining two are `list_markers` and `download_results`. They line up with what researchers can do through the connector: upload a de-identified slide, browse samples and markers, run or cancel an inference job, request cell segmentation and download results.